**I'm thinking of trimming old turns in my own code instead of using context editing. It's the same thing in the end, right? My conversations include thinking blocks.**

The two approaches differ for thinking blocks. On Claude models with preserved thinking, context management performed on the server never makes thinking blocks invalid. Changing earlier turns yourself, on the client, can invalidate the thinking blocks of every assistant turn that comes after the change.

The server-side option here is context editing, a Claude API beta enabled with the `context-management-2025-06-27` header. Its strategies, `clear_tool_uses_20250919` for tool results and `clear_thinking_20251015` for thinking blocks, are applied by the API before Claude gets the prompt, while your application's history stays unmodified.